Checking model support once is enough when an agent on Amazon Bedrock's `bedrock-runtime` needs Claude for both browser use and computer use, because a model that works with one toolset works with the other. Support is limited to select models, and the calls go through the InvokeModel API. In the request's `tools` array, computer use is the entry typed `computer_toolset_20260801`, and browser use is the one typed `browser_toolset_20260801`.